When a Claude Managed Agents session emits an `agent.custom_tool_use` event, the client should keep that event's `id`, a string such as `sevt_abc123`. The result sent later has to say which call it belongs to, and this event ID is how it does so. Java code passes the value to `customToolUseId` on `BetaManagedAgentsUserCustomToolResultEventParams`, a class in the Anthropic Java SDK package `com.anthropic.models.beta.sessions.events`.

```java
client.beta().sessions().events().send(session.id(), EventSendParams.builder()
    .addEvent(BetaManagedAgentsUserCustomToolResultEventParams.builder()
        .customToolUseId("sevt_abc123") // the event being answered
        .addTextContent("All 42 tests passed.")
        .build())
    .build());
```